A developer writing a product catalog generator for an online shop wants Claude to keep revising until a checklist is met. They try to pass the checklist as an argument when creating the session.

Claude Managed Agents (beta) handles this with an outcome, a deliverable that a grader scores against a rubric. An outcome is not a session-create field: `outcome`, `rubric` and `description` do not go on `sessions.create()`. The session is created normally, as in this Python SDK call:

```python
session = client.beta.sessions.create(
    agent=AGENT_ID,
    environment_id=ENVIRONMENT_ID,
    title="Spring catalog",
)
```

The outcome is always sent as a `user.define_outcome` event carrying the `description` and `rubric`, for example through `client.beta.sessions.events.send`. The agent starts working on receipt. To save a round trip, a single `user.define_outcome` event can instead go in the session's `initial_events` array, where it remains an event under the same rules.